Dictation, Claude's feature for turning speech into text in the message box, is a better choice than voice mode (Claude's spoken conversation) in three cases. The first is a long, messy request, because speaking is faster than typing and Claude can understand rough phrasing. The second is when you need to look over and edit your prompt before sending it. The third is when you want the response as text, such as a plan, a table or a draft that you can see, copy or edit.